No events arriving at a Zoom Phone Smart Embed listener is a symptom with four things to verify. A developer confirms that approved domains are set in the Smart Embed app settings, that the `postMessage` origin checks are right, that the code follows the `onZoomPhoneIframeApiReady` sequence, and that the iframe comes from `https://applications.zoom.us`. This checklist belongs to the Phone troubleshooting guide, `skills/phone/troubleshooting/common-issues.md`, in the Zoom Plugin, a partner-built Claude plugin.